**Q: A teammate described the example STACK.md in anthropics/oncall-kit as basically one table plus two short sections underneath. Is that accurate?**

Yes. The fictional run1-webshop `STACK.md` is built around a table with four columns: Capability, Bound to, Probe result and Notes. Each row names an on-call capability, the connection or channel that it is bound to, what a probe of that binding found, and supporting details. The header and first row look like this:

```
| Capability | Bound to | Probe result | Notes |
|---|---|---|---|
| `metrics` | the Grafana connection | ✅ listed dashboards; read checkout.* series | key dashboards: "Checkout funnel", "Payments SLO" |
```

After the table come a "Gaps" section, which has two entries in this example, and then an "Access posture" section.